On a Python version older than 3.10, code that handles Claude API Message Batch results with the Anthropic SDK compares `result.result.type` through `if` and `elif`, as shown for a `result` taken from `client.messages.batches.results(...)`. The chain stands in for `match/case`, a syntax that needs Python 3.10+ and would open with `match result.result.type:`.

```python
if result.result.type == "succeeded":
    msg = result.result.message
elif result.result.type == "errored":
    api_error = result.result.error.error
elif result.result.type == "canceled":
    print(f"[{result.custom_id}] Canceled")
elif result.result.type == "expired":
    print(f"[{result.custom_id}] Expired - resubmit")
```